**Why an MCP connector call can stall behind a four-minute test run**

An unfinished server tool or MCP connector call makes no progress until the application sends another request to the Claude Messages API. If an async tools loop sits idle for four minutes while tests run, that pending call sits idle too. Before pausing, check whether the response has `stop_reason` `tool_use` along with a `server_tool_use` or `mcp_tool_use` block that has no result. If so, reply to the `tool_use` blocks without delay. That includes the call to the wait tool, which your application would otherwise leave open until an async result is ready.